**Two schema checklists or one?**
*My app uses schema-shaped JSON replies from Claude and also tools marked `strict: true`. I'm writing a linter.*

One list of supported keywords serves both. JSON outputs (a response that follows your schema) and strict tool use (`strict: true` on a tool) go through the same grammar pipeline and share the same limitations on standard JSON Schema. For example, `oneOf`, `not`, external `$ref` and numerical constraints like `minimum` return a 400 error in either place, and objects need `additionalProperties` set to `false` in both.

The split your linter should account for is by model generation: some rules and limits differ on Claude 5.5 and earlier models.